**Forwarding every port that an app preview needs**

Tomás runs the MCP Inspector web client on a remote development machine and forwards only port `6274` to his laptop. The main page loads, but his charting tool's interface will not appear in the Apps tab.

The Apps tab renders MCP Apps (tools that carry UI) from listeners separate from the web port. The sandbox listens on port `6275` by default, and `MCP_SANDBOX_PORT` changes it. When an app's UI resource declares `_meta.ui.domain`, its document is served from a third listener, called the app origin, on port `6278` by default. `MCP_APP_ORIGIN_PORT` changes that one.

Tomás should expose or forward both ports along with the web port, which with the defaults means `6274`, `6275` and `6278`. If he moves either listener, he forwards the new port number instead.